**Can someone show a Python call that lets Claude use a server behind my MCP tunnel?**

This Anthropic Python SDK example sends a Messages API request to `claude-opus-5-6` and reaches a private Model Context Protocol (MCP) server through an MCP tunnel on Claude Platform (research preview). Make the request in the workspace where you created the tunnel.

```python
import anthropic

client = anthropic.Anthropic()

response = client.beta.messages.create(
    model="claude-opus-5-6",
    max_tokens=1000,
    messages=[{"role": "user", "content": "Use the hello tool to greet tunnel."}],
    mcp_servers=[
        {
            "type": "url",
            "url": "https://echo.YOUR_TUNNEL_DOMAIN_HERE/mcp",
            "name": "echo",
        }
    ],
    tools=[{"type": "mcp_toolset", "mcp_server_name": "echo"}],
    betas=["mcp-client-2025-11-20"],
)

print(response)
```

Replace `YOUR_TUNNEL_DOMAIN_HERE` with your tunnel domain. The toolset's `mcp_server_name` matches the server's `name`, which is `echo` here. `mcp-client-2025-11-20` is an MCP connector beta, and nothing but the `url` is specific to the tunnel.